**How to ask Claude for a ranked list of documents (Python SDK)**

These steps follow `rerank_results(query, results, k=5)` from the Claude Cookbook's retrieval augmented generation (RAG) guide of July 2, 2024. The function takes documents found by vector search and has Claude choose the `k` most relevant. Below, `client` is an Anthropic Python SDK client and `get_text` is the guide's helper for reading a response's text.

1. Label each candidate. Claude sees only the summaries, each preceded by its index in square brackets and separated by blank lines.

```python
summaries = []
for i, result in enumerate(results):
    summary = f"[{i}] Document Summary: {result['metadata']['summary']}"
    summaries.append(summary)
joined_summaries = "\n\n".join(summaries)
```

2. Write the prompt. State the query, place the summaries inside `<documents>` tags, and request nothing except index numbers, most relevant first.

```python
prompt = f"""
Query: {query}
You are about to be given a group of documents, each preceded by its index number in square brackets. Your task is to select the only {k} most relevant documents from the list to help us answer the query.
<documents>
{joined_summaries}
</documents>
Output only the indices of {k} most relevant documents in order of relevance, separated by commas, enclosed in XML tags here:
<relevant_indices>put the numbers of your indices here, separated by commas</relevant_indices>
"""
```

3. Call the model, using the closing tag as a stop sequence.

```python
response = client.messages.create(
    model="claude-haiku-5-5",
    max_tokens=1024,
    messages=[{"role": "user", "content": prompt}],
    stop_sequences=["</relevant_indices>"],
)
```

4. Parse the reply. The stop sequence trims the closing tag, so the text from `claude-haiku-5-5` looks like `<relevant_indices>1, 4, 7`. Keep what follows the opening tag, then split on commas and convert each piece to `int`.

```python
response_text = get_text(response).strip()
indices_str = response_text.split("<relevant_indices>")[-1].strip()
```